Terms still need accepting, and the Anthropic account team still has to give its confirmation before the rest of setup begins, even for a company that is already approved. What such a company is spared is asking for access in the first place. This is how Enterprise Frontier Safeguards (EFS) onboarding opens for an approved company on two platforms, Claude Models on Google Cloud (Anthropic managed) and Claude Platform on AWS.